**Shortcut for side chat? Works in cloud sessions?**

*Claude Desktop, Code tab. How do I open a side chat, and is it local-only?*

There are two ways to open one. From the keyboard, press **Cmd+;** on macOS or **Ctrl+;** on Windows. Or type this in the prompt box:

```
/btw
```

It isn't limited to local work: side chats are available in local, SSH, WSL, and cloud sessions. A side chat is a place to ask Claude a question about the current session without derailing it, and its answers aren't added to the main conversation automatically. Close it when you're done to go back to the main session.